A developer who sends a `wrkspc_...` value in the `anthropic-workspace-id` header on Claude Platform on AWS already has the last piece needed to name that workspace in AWS IAM. That tagged ID follows `workspace/` in the resource segment. Before it come the account ID and the region the workspace is bound to, and the region is never left blank. Assembled, these parts form the workspace ARN:

```text
arn:aws:aws-external-anthropic:{region}:{account-id}:workspace/{workspace-id}
```